**Is accepting the ZDR terms just a formality, with nothing changing until we configure it?**

*I was going to have our admin accept now and sort out workspaces next sprint.*

Reverse that order if you have Legacy ZDR. In that case, accepting the terms for offering zero data retention (ZDR) to your customers ("end customers") in Anthropic's Verification Portal turns on access with ZDR to the Claude models the terms cover. It reaches every workspace without 30-day retention in the organizations that serve your end customers. Read how to separate eligible traffic before the admin accepts.

A second case applies on Claude Models on Google Cloud (Google managed), where acceptance can give ZDR to an entire linked project. Review how to keep ZDR off a Google Cloud project first.